**Q: In the Canopy app design, how would a client change a bunch of issues at once, and how does it post a comment on one?**

Both have their own entries in the endpoint map of the Canopy build plan, the specification for a JIRA-like app in the archived `anthropics/riv2025-long-horizon-coding-agent-demo` repository. `bulkUpdate` is a PUT to `/issues/bulk` whose body follows `BulkUpdateIssuesSchema`, and it returns an array of `IssueSchema`. `addComment` is a POST to `/issues/:id/comments` with a `CreateCommentSchema` body, and it returns `CommentSchema`.

```typescript
bulkUpdate:     { method: 'PUT',    path: '/issues/bulk',           body: BulkUpdateIssuesSchema, response: z.array(IssueSchema) },
addComment:     { method: 'POST',   path: '/issues/:id/comments',   body: CreateCommentSchema,  response: CommentSchema },
```